A backend developer named Tomás asks the Claude API for his workspace's rate limits and gets back a much shorter list than he expected. One group appears with a single limiter type, and he suspects that his request is broken.

The request is working as designed. The List Workspace Rate Limits endpoint, `GET /v1/organizations/workspaces/{workspace_id}/rate_limits`, returns by default only the groups and limiter types that have a workspace-level override, meaning a value stored for that workspace in place of the organization's value. The `include_inherited` query parameter controls this, and it defaults to `false`. A group with no override is left out, and within a listed group the limiter types without an override are left out as well.

The short default list tells Tomás what has been customized for his workspace. To see the inherited organization values too, he sets `include_inherited=true` on the request.